**When a scratch calculation changes the winner**

Suppose a throwaway script, written while hill-climbing a Claude-powered app against a fixed eval, yields a number that favors a different variant (one tried version of the app) than the recorded scores do. The `/claude-api hillclimb` workflow stops there and folds the number into the record before recommending anything. The runner's grader starts writing it on every result row, earlier variants are re-graded in place so all are compared on equal terms, and both the report and the status table are rebuilt. The new measure is declared in `_state.json`, under `metrics`.